**How many of the secrets for self-hosted Claude Managed Agents on Compose do I have to come up with myself?**

One value is yours to fill in. Open `.env` in an editor and replace the placeholder in `ANTHROPIC_API_KEY=sk-ant-...` with your Claude API key. The quickstart's block that creates `.env` generates the other secrets with `openssl`:

```bash
CMA_PG_PASSWORD=$(openssl rand -hex 32)
CMA_SERVER__API_KEY=$(openssl rand -hex 32)
CMA_STORE__CREDENTIALS_ENCRYPTION_KEY=$(openssl rand -base64 32)
```

`CMA_PG_PASSWORD` is the database password, and `CMA_SERVER__API_KEY` is the key that applications send to the server. `CMA_STORE__CREDENTIALS_ENCRYPTION_KEY` encrypts the server's stored secrets. The formats differ: the first two use `-hex 32`, while the encryption key uses `-base64 32`.